**A harmless-looking header that still prompts**

Dmitri added `X-Client-Version` to his company's centrally delivered Claude Code configuration, thinking of it as a simple label. Developers on API keys now face an approval prompt, and he can't see a credential anywhere in it.

The header sits in `ANTHROPIC_CUSTOM_HEADERS`, delivered by server-managed settings (Claude for Teams and Enterprise). From v2.1.251, Claude Code inspects that value to decide whether its security approval dialog is needed in sessions that ask for approval. The check matches words inside each header name, and `X-Client-Version` contains `client` and `version`, so it requires approval.

Malformed lines need approval too. That covers a line whose name isn't a valid HTTP header token, and a line whose value holds a character an HTTP header can't carry. Dmitri should review both the words in each name and the validity of each line.